In self-hosted Claude Managed Agents, risk detection reviews agent sessions with the help of a language model, and that model is Claude Haiku 5.5. The work is organized into checks, and a check reviews a set of sessions. Each review that a check performs calls Claude Haiku 5.5. Because the reviews are model calls, the rates that apply on the Claude API are the ones listed for Claude Haiku 5.5 under Model pricing.